**Which browser actions need a person to sign off, and is one prompt per Claude response enough?**

With Claude's browser use tool (`browser_toolset_20260801`), a human should confirm consequential actions and anything that requires affirmative consent: purchasing, modifying accounts, messaging, and accepting terms.

One prompt per response is too coarse. A single turn can carry several calls, known as a batch action, which you run in order. A turn might hold a `left_click`, a `type`, and a `key` call, and the consequential step could be any of them. Put the check in your executor, the code that runs the calls, so that it happens before each individual call.